**I thought vaults in Claude Managed Agents were only for MCP logins. Can they also hold a secret my agent needs as an environment variable?**

They cover both. The vaults that you list in a session's `vault_ids` array, with IDs of the form `vlt_*`, supply two kinds of secret. The first is MCP credentials, which auto-refresh. The second is `environment_variable` secrets, which are substituted at egress.

Timing is the constraint to plan for. `vault_ids` is optional, but it is accepted only when the session is created, and an update request that sets it is rejected. Work out every vault the job needs, for MCP servers and for environment variables alike, and pass those IDs in the create call.